**Pulling an organization's plugin numbers with curl**

To find out how often an organization's members install and invoke plugins, start with an API key that has the `read:analytics` scope, because the request requires it. Pass that key as a bearer token. A version header can be included, although it is not mandatory:

```bash
curl https://api.anthropic.com/v1/organizations/analytics/plugins \
    -H 'anthropic-version: 2026-10-21' \
    -H "Authorization: Bearer $ANTHROPIC_API_KEY"
```

Dropping the optional `anthropic-version` line leaves only the authorization header. The endpoint reached by this command is Get Plugin Usage, part of the Claude API's organization analytics.